Reconciling separate statements by hand is the manual route to seeing a household's alternative investments before a meeting. Anthropic's Claude for Financial Advisors plugin offers another way: data drawn from either iCapital or Addepar is turned into a summary that is ready for the meeting and displayed next to the remainder of the portfolio. The skill that does this is named Alternative investments brief.